`calendar:write` and `calendar:write:admin` are Zoom classic OAuth scopes described as "Manage calendar", and the Zoom plugin in Anthropic's knowledge-work-plugins repository lists 16 APIs for each. Events can be inserted, quick added, imported, updated, moved and deleted. Calendar APIs create a secondary calendar, update a calendar and delete a calendar owned by a user. The rest insert, update and delete calendars in the user's own calendarList, create, update and delete ACL (access control list) rules, and patch the authenticated user's calendar settings.